**Q: Two separate Claude organizations have teams in the same Slack Enterprise Grid. Ours connected the Grid; theirs connected one workspace. Who owns what?**

An Enterprise Grid groups several Slack workspaces under one company. While your connection to the Grid is active, your organization also owns every workspace in it that no other organization has connected. The workspace that the other organization connected falls outside that rule, so your Grid connection doesn't give it to you. In the Claude Tag API (beta, Claude Enterprise organizations only), a workspace or channel that you don't own returns the same `404` as one that doesn't exist.

Don't look for a Grid object to query, either. The Grid isn't a resource of the Claude Tag API and has no ID in it.